Daniel joined a university's operations team last month and was asked to assist with bringing in Claude Enterprise. He has never touched the product, he isn't an Owner of the organization, and he assumes any training for administrators will be closed to him or over his head.

Neither point rules him out of the Claude Academy course "Deploying Claude Enterprise with Confidence." The course assumes no prior exposure. Owner access to a Claude Enterprise organization does help a learner work along, because the five decisions it covers (Structure & Identity, Access, Governance, Spend, and Visibility) are organization-wide settings that take Owner-level access. That access isn't required to finish the course, so Daniel can complete it with the permissions he has today.